A career adviser at a law school has three graduates heading to New Orleans, Miami and Richmond. They ask whether they can form one study group and share a single set of materials.

The `bar-prep-questions` skill in the Law Student plugin of Anthropic's claude-for-legal repository gives her reasons for caution. It notes that Louisiana runs a civil-law exam that shares almost nothing with the Uniform Bar Exam (UBE). It also notes that Florida, Virginia and several other states keep state-specific essay days, either alongside or instead of the MEE, which is one of the three parts of the traditional UBE.

On that description, the New Orleans graduate gains little from UBE materials, and the other two each have state essay content to prepare. When any of them runs `/law-student:bar-prep-questions`, the skill has Claude confirm the exam's structure before it writes questions.